**Conditions on Claude Approvals rules**

A condition is an optional part of a rule in a Claude Approvals policy (public beta, Team and Enterprise plans). It can read two kinds of input. Facts describe the GitHub pull request, such as how many lines changed, who opened it, and which branch it targets. A classifier's answer is a model's judgment on a question such as how risky the change is. A condition can't read CI results, so CI should remain its own required check in GitHub.